A delivery cyclist, Farid, checks the forecast tile on his Android home screen before each shift. He got it by asking Claude for one and naming his city. Today the tile reads "Couldn't update."

This notice comes from a widget made with Claude for Android, a feature in beta on the Pro, Max, and Ultra plans. The first step is simply to tap the notice. If it stays, Farid opens the widget's page, either by tapping the widget outside its buttons or by tapping it in Artifacts in the Claude app. There he taps "Fix with Claude" or "Ask Claude," if one of them shows. Neither button is certain to appear, and he can also ask Claude for a fix in the chat where he made the widget. Changing a widget counts toward his plan's usage limits.